A first-year reading teacher does not know the jargon yet. She has a lesson in hand and simply types, "my students are at different levels." She wonders whether she needs special wording to get help adjusting it.

Plain wording is enough for the `k12-lesson-differentiation` skill in Claude for Teachers. Its description lists two kinds of trigger. Explicit requests to differentiate, tier or scaffold a lesson are the first kind. Implicit signals are the second, and "my students are at different levels" is the example the description gives.

The description also sets the order of events: "Load this skill BEFORE asking the teacher any clarifying question about the lesson, tiers, or student levels." Claude is therefore instructed to load the skill first, and any question to her about the lesson or her students comes afterward.